**Timeline: The 2026–2027 Claude Campus Ambassadors Program**

Claude Campus Ambassadors lets students lead student-driven AI initiatives at their schools with support from Anthropic. Anthropic runs it, with programmatic support from an external agency. The cycle below covers one full school year.

**September 1: applications opened.** There was no fee to apply. Anthropic's programs accept applications from students anywhere in the world, although the Grad and PhD programs may draw from a smaller pool of schools during the initial pilot period.

**Review.** Anthropic's stated approach was to review applications on a rolling basis. Two conditions apply to anyone who participates: the student must be at least 18 years old and must hold work authorization in the country where they study.

**September 12: applications closed.** The program is closed for Fall 2026.

**September 2026: the program year begins.** Participation is free. All selected campus ambassadors receive a cash stipend of USD3,600, subject to program terms. The amount is the same for undergraduates, for master's students in the grad track, and for PhD students and postdocs.

**June 2027: the program year ends.** The span from September 2026 to June 2027 makes the role a commitment for the entire school year.